`github_account_ids_added` and `github_account_ids_removed` are optional arrays of numbers on the Claude Compliance API activity `github_app_link_allowlist_updated`, which is listed by `GET /v1/compliance/activities`. They hold the numeric GitHub IDs of the organization or user accounts that an update added to, or removed from, the organization's allowlist of GitHub accounts for the Claude GitHub App. Each of the two arrays contains at most 1,000 entries.